# A staged plan for enforcing Inference hooks

Enforcement of Inference hooks, which ask your AI security server for an allow or deny verdict before Claude runs inference, does not have to begin with blocked users. The stages below are one possible order.

## Stage 0: find the person who can configure it

The feature exists only for Claude Enterprise organizations. Configuring it requires the claude.ai permission `organization:manage`, which belongs to two roles: Owner and Primary owner.

## Stage 1: watch

Start in shadow mode. Your server returns verdicts on live traffic, and those verdicts are observed but not acted on.

## Stage 2: sample

Set a rollout percentage so that a fraction of requests, which you choose, is inspected. Raise it at your own pace.

## Stage 3: decide who is exempt

Exclusions have a double condition. A member is exempt only when set to **Custom roles** and also assigned a role that you chose. Meeting one half leaves the member subject to the hooks.

## Stage 4: settle what failure means

Before verdicts start to block, pick the failure handling setting. It has two outcomes: block the request, or let it proceed uninspected. It takes effect when your server:

- can't be reached,
- returns an error, or
- doesn't answer within the timeout.

The same choice has a wider reach during a long outage. Sustained failures attributable to your server trip a circuit breaker, after which Anthropic stops calling the server and applies the setting to every request. The breaker can reset by itself once the server returns verdicts again.